**With ACH on self-serve Claude Enterprise, Anthropic just debits our bank account, correct?**

It works the other way around. ACH bank transfer on the self-serve Claude Enterprise plan is push-based, which means your organization sends the money and starts the transfer itself. Someone on your side goes into your bank's interface and sends the funds to Anthropic's virtual bank account number, abbreviated VBAN. Since the transfer begins with you, plan for that step: when ACH is your chosen payment method, the plan isn't activated until Anthropic receives the payment, and that can take up to five business days. Self-serve payments are in USD only.